The monthly report at a mining company counts "files uploaded by staff" in claude.ai, and the total includes files that no geologist remembers attaching. The report's code adds up every `files` entry in every message.

In the Compliance API's Get chat messages response, `files` is not limited to user uploads. A chat that continues in a session in the cloud comes back as one chat, and on an assistant message `files` can also contain files that Claude gave the user from that session. The message's `role` lets the Python report separate the two groups:

```python
uploads, on_assistant = [], []
for msg in chat["chat_messages"]:
    target = uploads if msg["role"] == "user" else on_assistant
    target.extend(msg.get("files") or [])
```

The entries on assistant messages still download through the content endpoint for `files`, the array that listed them. The endpoint serves Claude Enterprise organizations and needs the `read:compliance_user_data` scope.